Late on a Friday, a freelance web developer expects her checkout-page change to be up for review. Her edits are still sitting on her machine, and no pull request exists.

She had typed `/ship`, the Claude Code command that opens a pull request or merge request on GitHub, GitLab, Bitbucket, or Azure DevOps. In some cases `/ship` leaves the commit or the push to the user and says why. Its message can start with any of these:

- `Nothing committed or pushed`
- `Nothing pushed`
- `I didn't push anything`
- `There is no pull request to watch`
- `This branch has no open pull request`

She reads the reason, takes the step for her case, and runs `/ship` again with the same arguments. If she named a base branch the first time, as in `/ship origin/develop`, she types that same line again.